After signing her first customers, Mei found that her veterinary-records startup needed far more than a model. She had to pay for sales software, design tools and a way to move data around, and each one took time to choose.

The Claude Startup Stack is aimed at that part of a company. Anthropic introduced it on October 6, 2026, when it expanded Claude Startups, its program for founders building on Claude. The Stack is a set of benefits for the tools a startup runs on, ranging from sales to design to data engineering. The discounts and credits come from companies that are building with Claude, and they are available to Claude Startups members. Partners provide the offers under their own terms.